An address that Claude wrote itself is not fetchable while it exists only in Claude's output, but a round trip through your own tool changes that on Claude Platform. Say a client tool named `run_code` executes a script in which Claude printed a link. The link now sits in a client-side tool result, which the web fetch tool's URL validation accepts by default. To prevent this, exclude that tool's results with the `url_sources` parameter.